**Q: Does the Honeycomb plugin ship any hooks? If so, when do they run?**

It ships two, and both are tied to tool calls. The Honeycomb plugin's listing in the Claude plugin marketplace shows these hooks:

- `PreToolUse`, which runs before a tool call
- `PostToolUse`, which runs after a tool call

Between them, the plugin has one hook on each side of a tool call. They come with the rest of the plugin's contents for Honeycomb observability: skills such as `metrics-queries` and `otel-instrumentation`, the `/honeycomb-setup` command for connecting the Honeycomb MCP server to Claude Code, and the `honeycomb-investigator` and `instrumentation-advisor` agents.